**Will the reviewer see the fix I made after submitting my Claude plugin?**

*I selected Publish to org this morning, then corrected a mistake in the plugin. I'm assuming the review always looks at my latest version.*

It doesn't. Under the **Requires review** option of your organization's **Publishing** setting, the version you submit is frozen. Edits you make afterward aren't part of that request, so the Owner reviews the plugin as it was this morning, without your correction. If you don't want that version considered, you can withdraw the submission from the plugin's page while it's still waiting. Publishing to the organization's library is available on Claude Team and Enterprise plans.